**Q: I assumed the key always goes in `x-api-key`. Is that the way to authenticate when listing local sessions through the Claude Compliance API?**

Not necessarily. For `GET /v1/compliance/apps/sessions/local`, the `x-api-key` header is optional, and Anthropic's example request leaves it out. That request authenticates with an `Authorization: Bearer` header carrying the compliance API key, which it reads from the environment variable `ANTHROPIC_COMPLIANCE_API_KEY`:

```bash
curl https://api.anthropic.com/v1/compliance/apps/sessions/local \
    -H 'anthropic-version: 2026-10-21' \
    -H "Authorization: Bearer $ANTHROPIC_COMPLIANCE_API_KEY"
```

The key determines the scope of the results: the List local sessions endpoint returns sessions across the organizations that key may read.